SDK middleware, the Anthropic SDK hook for intercepting and modifying requests and responses, has the status Available for the Messages API with all models on these platforms:

- Claude API
- Claude Platform on AWS
- Claude Models on Google Cloud (Anthropic managed)
- Claude Models on Google Cloud (Google managed)
- Amazon Bedrock
- Amazon Bedrock (bedrock-runtime)
- Microsoft Foundry